# Decision guide: four ways to reach Claude through a Google Cloud project

Your company uses Claude Models on Google Cloud (Google managed), in which Google operates Claude on Agent Platform, formerly Vertex AI. Whichever route you take, have two values at hand: the project ID and the region. Claude Code, Claude Desktop and the SDK clients ask for both.

**You are setting up Claude Code for yourself.** Use the login wizard. Run `claude`, select 3rd-party platform, then Google Vertex AI, the label under which the prompt still lists Agent Platform. Someone who is signed in already reaches that menu with `/login`. The wizard verifies which Claude models the project can invoke, lets you pin them, and stores the outcome in your user settings file. You don't export anything yourself.

**You are running Claude Code in CI or rolling it out by script.** Skip the wizard and set environment variables in the shell that launches `claude`:

```bash
export CLAUDE_CODE_USE_VERTEX=1
export CLOUD_ML_REGION=global
export ANTHROPIC_VERTEX_PROJECT_ID=YOUR-PROJECT-ID
```

Should `/status` afterwards lack an API provider line, the process isn't receiving these variables.

**You want the desktop app or Claude Cowork.** Use Claude Desktop, which can draw on the same project and is where Cowork sessions run. Deployment to all devices is normally an IT administrator's job, so ask whether it has been done. For a trial on a single device, you can enter the same values by hand.

**You are calling Claude from your own code.** Install an SDK and make requests with its `AnthropicVertex` client, which is the client for the Google managed service.